A user who asks for an activity summary without naming a period gets one covering the last 24 hours. That window applies because the digest skill of Anthropic's Enterprise Search plugin (GitHub repository anthropics/knowledge-work-plugins) instructs Claude to fall back on one particular flag when no flag is specified:

```
--daily
```

To look further back, the user has to ask explicitly, with `--weekly` for 7 days or a custom range like `--since 2025-01-20`.